The latest version of your Claude SDK is the one to pair with the tool runner, the beta helper that executes tools when Claude calls them. The cutoff date to know is August 26, 2026. Versions released before it can run the tool calls of a turn that stopped with `schema_enforcement_failed`, and that includes a call left unfinished. This stop reason, which models later than Claude 5.5 can return, marks the rare response that doesn't match your schema, and the runner normally doesn't execute that turn's calls.